The product lead at a catering company has a list of ten features and budget to bring only one into Claude. She can't decide between the ordering flow, the company history pages and the full back-office system.

An MCP App, an interactive interface displayed inside a Claude conversation, works best for a task the user can finish right there in the conversation. Anthropic's guidelines name good candidates: work that fits naturally into conversation, such as data analysis, document review or project coordination; communication and collaboration context, such as message search results, conversation threads or team member profiles; tasks with a clear start and end, such as booking, ordering or scheduling; information users can act on immediately; and functionality that meaningfully extends Claude's capabilities. Ordering has a defined beginning and end, so it is the feature on her list to build first.